After finishing a fiddly month-end reconciliation, a payroll specialist wants to turn what he did into something a new hire can follow. He uses Scribe and Claude and asks which tools relate to his own activity, as opposed to existing documents.

Scribe MCP, which connects Scribe to Claude through the Claude marketplace, lists three activity tools:

```
search_my_activity
read_activity_steps
create_scribe_from_activity
```

The names match the three parts of his goal. `search_my_activity` refers to searching the user's own activity, `read_activity_steps` to reading the steps of an activity, and `create_scribe_from_activity` to creating a Scribe from an activity. To use them, his company must be a Scribe customer on Optimize, or on Capture (Enterprise Grid / Global), since those are the customers to whom Scribe MCP is available.